Shallow reasoning on a complex problem can tempt a developer to rewrite the prompt. With Claude Opus 4.8, the recommended fix is a higher value of the effort parameter, the setting that trades token spend for intelligence: move to `high` or `xhigh`. Suppose a difficult workload runs at `medium` and shows under-thinking. Increase effort first, then turn to direct prompt instructions if you want more precise control.